**Adding organization-wide text to the Code session system prompt**

An administrator of Claude Desktop on 3P (third-party) can add the organization's own instructions to every Code session. The system prompt then holds Claude Code's own content first, followed by the added text. Nothing in this arrangement switches off `CLAUDE.md`, whose instructions remain in force. The configuration key that carries the added text is `organizationInstructions`.